One federation rule on Claude Platform may cover several workspaces, which leaves open where a workload's Messages API requests go. The choice is made during the federation token exchange, by setting `workspace_id`, and it matters because a misrouted request can succeed without Enterprise Frontier Safeguards (EFS). The workload may also need to onboard EFS customers through the user profile and eligibility list calls. For those onboarding calls, it authenticates with a Workload Identity Federation token scoped to `workspace:developer`.